Henrik has just opened a woodworking studio, and a customer has written about a late cutting board. Nothing about his writing style has been recorded yet, so he is unsure what a drafted reply could be based on.

In Anthropic's small-business plugin, the ticket-deflector skill covers the case where the shared file `voice-profile.md`, which holds the owner's writing voice, contains no profile. Claude is told to follow that file's "When there is no sample" instruction and ask for three emails the owner was happy with. Henrik could paste in three messages he liked sending. If he declines, or has nothing handy, Claude is to write plainly and say that the draft is un-voiced. It is not to invent a personality for him. The skill exists to produce replies that sound like the owner.